**Plugins on a disk that cannot be written to**

At a university lab, Sofia installs Claude Code plugins into a read-only folder on shared workstations. One plugin ships its MCP server as a packaged bundle, and her workaround was copying the plugin to a writable folder for each student so that it would load.

Claude Code 2.1.325 (November 13, 2026) removed the need for that copy. It changed plugin MCP bundles, the `.mcpb` and `.dxt` files, to unpack under the plugins directory instead of in `.mcpb-cache` inside the plugin's own folder. As a result, read-only plugin folders load.

Sofia should expect one side effect: a bundle that is fetched by URL downloads again once. After updating the workstations to 2.1.325 or later, she can point Claude Code at the read-only folder.